**`/v1/memory_stores` and incompatible beta headers**

`/v1/memory_stores`, the Claude API's beta memory store endpoints, show that endpoint-specific beta headers applying to the same endpoint can't always be combined. There, `agent-memory-2026-07-22` takes the place of `managed-agents-2026-04-01`, so a request names the memory beta without the other:

```http
anthropic-beta: agent-memory-2026-07-22
```

A request that carries both values gets a `400` error. Claude Managed Agents for Amazon Bedrock differs: its memory store endpoints take `managed-agents-2026-04-01` instead.